Sessions in Claude Managed Agents (beta) work as state machines. Each one is an instance of an agent inside an environment, and its job is to track progress. Execution itself is driven by events, such as a `user.message` sent to delegate a task. Creating a session with no `initial_events` therefore registers it without starting work, since no event has arrived to drive anything yet.